A developer of a travel-planning chat app replays captured conversations and adds up every warning in the API responses. The total is alarming, and she cannot tell whether a fix helped.

Her app uses Claude Fable 5.1, a model with preserved thinking: each `thinking` block's `signature` records the system prompt, tools and messages before it, and the Claude API checks that record when the block is sent back. With `drop_block` set, a failing block is dropped and reported in the response's `input_transformations`.

She should count new dropped blocks per conversation, not entries per request. A block that fails once fails again on each later request that replays it, so summing entries counts the same loss repeatedly. She keeps a set of already-seen blocks for each conversation and counts a block only the first time it appears.